**Self-check quiz: preserved thinking reports on the Claude Messages API**

Background: with the beta header `thinking-binding-controls-2026-08-01`, responses list problem `thinking` blocks in `input_transformations`. The request field `thinking.block_binding.prefix_mismatch_behavior` (`"error"` or `"drop_block"`) turns enforcement on.

**1. A Claude Fable 5.1 request leaves the field unset and gets no error. One early message was edited, and four thinking blocks follow it. How many entries come back?**
Four. Each block after the edit receives its own `thinking_mismatch_allowed` entry, and the reason is `prefix_binding_mismatch` every time.

**2. Can the same entry type appear once the request sets the field?**
No. A request that sets it never gets `thinking_mismatch_allowed`.

**3. The replay script `drop_block_probe.py` receives such an entry anyway. What does it report?**
Since it sends the field on every request, it infers that something removed the field before the API saw it. It leaves the turn unevaluated and calls the run inconclusive.

**4. How does the probe treat a `reason` outside the three it knows?**
It flags the reason as `WARN`.

**5. One conversation shows `model_binding_mismatch` and another shows `prefix_binding_mismatch`. Which needs a fix in the harness?**
The second, because its history changed after being sent. The first moved to a model that cannot read the block, which is not a defect in your code.

**6. A response includes `anthropic-thinking-prefix-mismatch`, but it gives no kind, pattern or changed path. What could explain that?**
The block may come from another organization. Those details are supplied only for blocks your own organization created, and other blocks get the bare fact. The header is also unpublished and may change or stop without notice.